**Two similar labels in the Claude Console: Encryption keys and Encryption key**

Administrators who set up customer-managed encryption keys (CMEK) on Claude Platform meet two labels that differ by one letter. They sit at different levels, and each goes missing for its own reasons, so a diagnosis starts by establishing which one is absent.

The plural label, **Encryption keys**, names a section on the Data retention page. It is reached by choosing **Organization** in the dropdown menu at the top of that page, so the dropdown is the first thing to check when the section seems to be gone. When **Organization** is selected and the section still doesn't show, the reason is either the signed-in user's role, which may not include the section, or that CMEK hasn't been turned on for the organization.

The singular label, **Encryption key**, names a setting that belongs to a workspace. Its presence depends on retention: only a workspace that retains data has it. A workspace that doesn't retain data shows no such setting, and the remedy is to select **Standard data retention** for that workspace first.

The retention requirement can also surface as an error message. Consider an organization that uses legacy zero data retention (Legacy ZDR) and tries to attach a key to a workspace that doesn't retain data. The attach is refused with this text:

```text
CMEK keys can only be attached to workspaces in this organization that have inference data retention enabled.
```

The message signals Legacy ZDR, and the order of operations matters. The workspace is switched to **Standard data retention** first, and the key is attached afterward.